# Troubleshooting: gateway behavior after updating a third-party Claude Desktop deployment

These entries apply to third-party (3P) deployments of Claude Desktop, where a managed configuration selects the inference provider.

**Symptom: a developer's provider environment variable has no effect in the Code tab.**
This is expected from v2.9939.2 (2026-09-24). That release made Code tab sessions ignore every Claude Code provider-selection environment variable set in the user's own environment or in the app's Settings. Most had been ignored already. Change the provider in the managed configuration.

**Symptom: the identity provider expects a resource value that is not a web address.**
Update to v2.9939.2 or later. It let `inferenceIdpOidc.resource`, and `inferenceGatewayOidc.resource` in existing gateway configurations, accept an identifier with a scheme of its own, such as an AD FS relying-party identifier (`urn:…`). The app sends it exactly as written, so check the spelling. URLs and values without a scheme behave as before.

**Symptom: network logs stopped showing Claude Code telemetry to `api.anthropic.com`.**
Look for `inferenceGatewayAuthScheme: "x-api-key"` in the configuration. On such gateways, v2.9939.2 stopped Code and Cowork sessions from sending usage telemetry, error reports, and release-note and registry fetches to that host, as if `disableNonessentialTelemetry` were `true`.

**Symptom: sessions have a 1M-token context window that nobody selected.**
Version 2.19675.0 (2026-10-01) changed the default behind a gateway or custom base URL. Opus 4.7 and later, Sonnet 5 and later, and Fable 5 and later moved to 1M tokens. The earlier default was 200K unless the user picked "1M context".